`class Profile implements StructuredOutputModel` opens the standard layout of a structured outputs model in the Claude PHP SDK, a class that defines the JSON schema for Claude's response. The body starts with `use StructuredOutputModelTrait;` and continues with typed public properties. Any `#[Constrained]` attribute stands directly before the property that it constrains.

```php
class Profile implements StructuredOutputModel
{
    use StructuredOutputModelTrait;

    #[Constrained(format: 'email')]
    public string $email;
}
```